**A charting tool and where its output goes**

A plotting tool produces a chart on each call, and the harness could forward the chart as a new user turn. Placed there, it can never be pruned by the Claude API server, so only a client edit could remove it, and on models with preserved thinking such as Claude Mythos 5.1 that edit sacrifices the reasoning after it. Old tool results, by contrast, can be cleared through server-side context editing. The chart therefore belongs in the plotting call's own `tool_result`.